**I picked Claude Haiku 5.5 for a quick classifier and figured it wouldn't think unless I gave it a budget. Right?**

That's backwards on both counts. Claude Haiku 5.5 has thinking on by default, so a Claude API request with no `thinking` parameter already runs with it. Adaptive thinking is also the only thinking mode that Claude Haiku 5.5 supports. The fixed budget used by older Claude models, `thinking: {type: "enabled", budget_tokens: N}`, doesn't apply: sending `budget_tokens` to Claude Haiku 5.5 gets the request rejected with a 400. If your classifier code was adapted from an older model, delete the `budget_tokens` setting before pointing it at Haiku 5.5.